To separate Anthropic-managed skills from user-created ones on a Managed Agents agent, check each entry's `type`, which is `"anthropic"` or `"custom"`. Both kinds are resolved and carry `skill_id` and `version`, and this `version` is a string rather than a number. They are listed in the agent's `skills` array. The agent's MCP (Model Context Protocol) servers are described by a `name` and a `url` with `type: "url"`, in the `mcp_servers` array. Both arrays come back from Create Agent, `POST /v1/agents`, a Claude API beta requiring the `managed-agents-2026-04-01` beta header.